The owner of a landscaping company has a Canva Pro account and a green brand. He wonders why an assistant cannot simply find his usual layout by its name and get on with making posts.

The answer appears in the gotchas file of the canva-creator skill, which belongs to Anthropic's Small Business plugin. According to that file, Canva Pro and Teams users have no brand-template API access. If Claude guesses a template by name and generates with the wrong one, the owner receives designs in the wrong colors and fonts and has to redo the work manually in Canva.

The file's example of the mistake reads:

```
Found template "Square Post - Blue". Using this for all feed posts.
```

What follows is 8 designs in blue when the brand is green. The skill therefore has Claude ask Pro and Teams users which template to use.